OpenTelemetry (OTel) is the vendor-neutral standard through which the Claude API and the Anthropic SDK record traces, where a trace is the full record of one request through a system. The feature works with every model, from `claude-haiku-4-5-20251001` to `claude-fable-5-2`, so model selection plays no part in getting traces. What does vary is the set of traceable APIs: all seven supported platforms cover the Messages API, while Managed Agents is listed only for the Claude API, Claude Platform on AWS and Claude Models on Google Cloud (Anthropic managed).